**The `/v1/messages` prefix for Claude Code proxy rules**

`/v1/messages` is the prefix that proxy rules for Claude Code should match. In version 2.1.352 (December 17, 2026), Pro, Max and Ultra sessions with custom certificate or TLS settings began sending some model requests to paths under `/v1/messages/`. The release also announced that on January 5, 2027 or later, all paid subscriptions behind a proxy or custom CA (certificate authority) would send some requests to those paths.

```
/v1/messages
```